A model-railway layout planner has a home-made routine for marathon design chats: it counts characters in the history and, past a limit, makes a second call asking Claude to boil down the older turns. The developer would like to stop maintaining it.

Compaction, a beta feature of the Claude API, handles this on the server. Once a request's input tokens reach the compaction trigger, which defaults to 150K, earlier context is summarized automatically. In the TypeScript SDK it is enabled on `client.beta.messages.create` with `betas: ["compact-2026-01-12"]` and `context_management: { edits: [{ type: "compact_20260112" }] }`.

Support is limited to Fable / Mythos 5/5.1/5.2, Opus 4.6+ and Sonnet 4.6+, so the planner's model has to be one of those, for instance `claude-opus-5-6`. One duty stays with the app: the API returns a `compaction` block that must be sent back on later requests, which means appending `response.content` whole.